Because Claude can make mistakes, any Claude Science result needs your own check before you depend on it. Claude can help with that scrutiny in two ways. A question in the chat gets you an account of how a number or figure was made. Once Claude has run code with Claude Science, it can also check its work, either through auto-review, which uses up your usage faster when turned on, or through the Reviewer in the chat's activity panel.